A kitchenware seller has a water bottle titled with cheerful adjectives and asks how to make it easier for shoppers to find. The catalog-listings skill of the merchant agent, in Anthropic's anthropics/commerce-agents repository, has a specific definition for Claude to work from: "Search-friendliness is which record facts the title carries."

In practice this means two moves. Claude is to bring forward the words a buyer would type, such as a capacity, a material or a size, and to drop filler that carries none of them. The words come from the listing record, which Claude fetches with `get_listing` before proposing an edit. If the bottle's record states its capacity and material, those facts move into the proposed title and the adjectives that say nothing searchable come out.